**Q: I'm about to audit our MCP client and servers against the 2026-07-28 spec. What should I be searching our code for that's been deprecated?**

As of revision `2026-07-28` of the Model Context Protocol (MCP) specification, six features are in the Deprecated state:

1. Roots
2. Sampling
3. Logging
4. Dynamic Client Registration
5. The Sampling `includeContext` values `"thisServer"` and `"allServers"`
6. The HTTP+SSE transport

The first four were deprecated in `2026-07-28` itself. The `includeContext` values date from `2025-11-25`, and HTTP+SSE dates from `2025-03-26`. All six remain part of the specification but are scheduled for removal, so new implementations SHOULD NOT adopt them and existing ones SHOULD migrate before each feature's earliest removal, the point when it becomes eligible to be removed.